Sun-hee turns automated review results into bug tickets. Every ticket needs a location, a description and steps that show the failure, and she wants to know which pieces always arrive.

With the Claude Code `ReportFindings` tool (v2.1.196 or later), typed in the TypeScript Agent SDK, each finding has three required fields. `file` is the repo-relative path where the finding sits. `summary` states the defect. `failure_scenario` gives the concrete inputs and state that lead to the wrong output or crash. A fourth field, `line`, is optional and is 1-indexed, meaning the first line of a file is line 1.

```json
{
  "file": "src/cart.ts",
  "line": 42,
  "summary": "Total ignores item quantity",
  "failure_scenario": "A cart with two of one item charges for one"
}
```

Her ticket template can depend on the three required fields and should cope when `line` is absent.